**We need Claude to operate a web app drawn entirely on a canvas, and `read_page` returns almost nothing useful. Is the browser use tool a dead end here?**

It still works, through coordinates. When the accessibility tree doesn't describe the content, Claude's browser use tool (`browser_toolset_20260801`) falls back from element references to viewport-pixel targets. Claude looks at the page with `screenshot` and `zoom`, then clicks by `x` and `y`.

Canvas-rendered interfaces are one typical case. Embedded video, remote-desktop surfaces, heavily virtualized lists, and elements inside cross-origin iframes also often lack a useful node in the tree. For pages with frames, one task falls to you: Claude supplies a viewport coordinate, and your executor determines which frame that point lands in.